Claude Haiku 5.5 has a context window of 1M tokens and can produce output of up to 128K tokens. The context window is the amount of text, counted in tokens, that the model can work with at once, while the output figure caps how much it can generate. Anthropic lists both limits in its changelog announcement of `claude-haiku-5-5`.